An HR partner named Solveig has been asked to staff her university's first AI trial in the admissions office and has only a blank org chart. Who needs to be on it, and what is each person for? Anthropic's Enterprise AI Transformation Guide names four roles for a pilot team.

The pilot lead owns outcomes and coordinates across functions. Technical resources handle implementation and troubleshooting. Business users provide domain expertise and test real-world scenarios, which in Solveig's case points to admissions staff. Executive sponsors remove organizational barriers and maintain stakeholder alignment.

The guide pairs these roles with dedicated time commitments, so that AI does not become an additional responsibility for already-stretched people. Solveig can fill the chart by assigning names against each of the four roles and confirming the time that each person will give.